The executor model, set in the top-level `model` of a Claude Messages API request, constrains which advisors the beta advisor tool can pair it with, and that decides whether you can read the advice. Reading requires an advisor that returns plaintext and that the executor accepts. Some executors accept only advisors whose advice is encrypted. This Python request gives a Claude Sonnet 5 executor a plaintext advisor, Claude Opus 4.8:

```python
client = anthropic.Anthropic()

response = client.beta.messages.create(
    model="claude-sonnet-5",
    max_tokens=16000,
    betas=["advisor-tool-2026-03-01"],
    tools=[
        {
            "type": "advisor_20260301",
            "name": "advisor",
            "model": "claude-opus-4-8",
        }
    ],
    messages=[
        {
            "role": "user",
            "content": "Build a concurrent worker pool in Go with graceful shutdown. Keep it brief.",
        }
    ],
)
```